**Q: I thought sign-in rules in Claude for Government only affected brand-new users. Can editing one move existing staff?**

Yes. Claude for Government runs sign-in rules at every sign-in, so an existing person who now matches a rule pointing to a different organization is moved the next time they sign in. Two groups are treated differently:

* A Primary Owner of an organization is moved only if they are also a tenant administrator and that organization has another active Primary Owner.
* An account managed by your directory, meaning one created or linked through SCIM, is never moved by sign-in rules. Only provisioning rules, which match synced directory groups, move those accounts.